**Q: I already had a server in my Claude Code config and then added the same URL with `--web`. I assume the claude.ai connector takes over?**

It doesn't. `claude mcp add --web` flags this overlap with `MCP server has the same address` and then continues, but interactive sessions keep using the server in your Claude Code configuration. The `--web` form puts a connector on your claude.ai account and leaves your configuration unchanged, so the existing entry stays in place.

To have Claude Code use the claude.ai connector, remove the configured server or turn it off. If you're happy with the configured server handling your interactive sessions, you can leave it as it is.